Organizations may transform different stages of their software development lifecycle (SDLC) at different times, based on their needs. Adoption order follows dependencies, listed under "Prerequisites", and differs from the sequence Plan, Design, Build, Test, Deploy, Maintain; any unit that needs nothing first is a valid starting point. Every unit explains what changes, how to get started, the steps to implement it, governance considerations and how to measure success. These modular units, grouped into six non-linear stages, are the "plays" of Anthropic's AI-native SDLC playbook.